**SDK Architecture Pattern document (zoom-meeting-sdk-windows)**

SDK Architecture Pattern, stored at `concepts/sdk-architecture-pattern.md`, is the document that the zoom-meeting-sdk-windows skill labels its "MASTER DOCUMENT" and describes as the most important one. The skill belongs to the partner-built Zoom plugin in Anthropic's knowledge-work-plugins repository. It lists this file first on two reading paths: the one for implementing a specific feature of the Zoom Windows Meeting SDK, where it is marked "START HERE!", and the one for understanding the SDK's architecture.